**An identifier that application code can ignore**

Each slow call handled with async tools on the Claude Messages API ends up with two identifiers, and application code deals with just one. The call's `id` is the value that goes in a result's `tool_use_id`, for example `toolu_01`. The second exists for Claude's use alone and comes from the text that the API itself adds to running and late results. This is the call's short reference. It isn't the `id`, and the application neither sends nor parses it.